**Agent identity on a self-hosted Claude Managed Agents server**

Agent identity is the feature through which a self-hosted Claude Managed Agents server issues signed agent tokens. Self-hosting is available on request through an Anthropic account team, and the server takes its settings from one YAML file: `compose.config.yaml` on Docker Compose, or the Helm chart's `server.config` value on Kubernetes.

No dedicated switch is needed to enable the feature. Giving a value to any of the agent identity settings, such as `agent_identity.token_lifetime`, turns it on, and two requirements follow.

The first is an issuer. `agent_identity.issuer` (environment variable `CMA_AGENT_IDENTITY__ISSUER`) holds an `https://` URL, and agent tokens carry that URL as their `iss` claim.

The second is a signing key, located in exactly one of three ways:

- `agent_identity.key_file` gives the path of a PEM private key.
- `agent_identity.key_secret` names a secret in your secret manager that contains the PEM private key. The name omits `secret_store.prefix`.
- `agent_identity.kms_key` points to a key management service. Its `provider` is `aws_kms` or `gcp_kms`, and a provider requires `key`: an ARN for AWS, or the resource name of a single key version for Google Cloud.

```yaml
agent_identity:
  issuer: https://agents.example.com
  key_file: /etc/cma/signing-key.pem
```

The token of a tool call also says who started the session, because `agent_identity.actor.enabled` defaults to `true`. The claim `actor_sub` carries the subject of the caller that created the session. The claim `actor_iss` carries the `issuer_url` of the `auth.issuers` entry (an OpenID Connect issuer configured for single sign-on) that this caller signed in through. These claims identify the session's creator, and they are no evidence that the caller approved the particular call.